A platform engineer at a game studio notices that one monitoring dashboard for the company's Claude organization has gone quiet. She needs to see how the latest deliveries went, extend coverage to a new team, and retire an old feed that nobody reads.

In the beta Claude API, each feed is a telemetry destination, an OpenTelemetry destination registered for the organization. Three methods share its path:

```
GET    /v1/organizations/telemetry_destinations/{destination_id}
POST   /v1/organizations/telemetry_destinations/{destination_id}
DELETE /v1/organizations/telemetry_destinations/{destination_id}
```

`GET` reads the destination's configuration, state and most recent delivery results, which is where she looks first for the quiet dashboard. `POST` changes the destination's settings, its state or which workspaces it covers, so it serves for the new team. `DELETE` suits the old feed: it deletes the destination and its workspace list.